Giving someone a share of a member-owned Plugin, or taking that share back, is done by members in claude.ai. A script in a Claude Enterprise organization can look at shares through the Claude Plugins API but cannot create or remove them there, because that API treats shares as read-only. When the script reads the list, every entry came from the Plugin's `owner`. The call that produces the list is List Plugin Shares, `GET /v1/organizations/plugins/{plugin_id}/shares`.